Order matters when infrastructure or an admin login may be in the wrong hands. Take a Claude Enterprise research preview MCP tunnel that displays "Use connect tokens for this tunnel" or a **Beta token**, where a cluster, host or Owner's account could be exposed. Step one is for an Owner to revoke the active Tunnels API keys through **Manage keys**. Next, ahead of any steps for an exposed key, comes a response that also checks each tunnel: "Respond to a compromised MCP tunnel."